**Porting note: moving a usage export from curl to the PHP or Ruby SDK**

A shell script that reads Claude Platform's Usage and Cost Analytics API (beta) does several chores by hand. This note sorts them into what an SDK port can delete and what it must keep. The endpoints are `GET /v1/organizations/analytics/usage` and `GET /v1/organizations/analytics/cost`.

*Delete: the header and the flag.* With curl, every call carries `anthropic-beta: analytics-usage-cost-2026-08-24`, and `--globoff` is needed because names such as `group_by[]` contain `[]`. The SDKs and the `ant` CLI send that header themselves.

*Delete: the paging loop.* The script checks `has_more`, and while it is true, resends the identical parameters with `page=<next_page>` added. The SDKs and `ant` fetch later pages for you. PHP does so through `pagingEachItem()` and Ruby through `auto_paging_each`.

*Keep: recovery from HTTP 410.* The cursor that marks your place expires when the data refreshes. The API then answers 410, and an SDK iterator surfaces it just as curl does. In both cases the read begins again from page one, so the port still needs an outer retry around the whole iteration.

*Reconsider: the page size.* `limit` is a count of rows. It defaults to 20 and can be raised to 1,000, so a script that never set it has been paging 20 rows at a time. On `/cost`, a page can hold more rows than `limit`, because the rows produced by splitting on `cost_type` or `token_type` are not counted against it. Code that assumes a page never exceeds `limit` entries needs fixing in either language.